A podcast show-notes generator displays each customer's spending limit in its settings screen, copied from what the customer reported at signup. One production company has now changed which of its Claude organizations pays, and the screen still shows the old figure as if it applied.

The developer should drop that figure. Under Linked billing, part of the Claude Platform OAuth beta, a customer's Claude organization pays for requests from your app, and the customer's own spend caps stop usage at an amount. When the customer moves to another Claude organization by unlinking and approving again, the first organization's spend cap for your app doesn't carry over to the other organization.

Even though the move reuses the same user profile and scope, neither the developer nor the production company should count on the earlier cap to limit usage afterward.